**Files to remember with, files to repair**

Keeping information so that a later conversation can retrieve it is one file task, and opening a source file to correct a bug is another. The Claude API has a tool for each. Cross-conversation storage in files under your control is the role of the memory tool. Viewing and changing text files while debugging, fixing, or improving code is the role of the text editor tool (`text_editor`). In both cases your application, not Anthropic, runs every call.